An app that wants events from just one Zoom meeting still receives them for every meeting in the account if it uses webhooks or WebSockets, and its own code must pick out the right meeting ID. These subscriptions are set in the Zoom Marketplace portal when the app is created. The event-subscription guide of the Zoom plugin for Claude says so directly: "You cannot dynamically subscribe to webhooks/WebSockets for a single meeting".